Mod authors in Claude Code who want heavier text should use `weight`, because `bold` was deprecated in its favor in version 2.1.299, released October 14, 2026. That release put `weight` on a mod's `Text` together with `size`, `mono` and `tabular`. For spacing, it offered named steps, `xs` through `xl`, which belong to a mod's `Box`.